**When `FAIL` is the expected result**

A line such as `FAIL outside IPv4 connects` is no cause for alarm when the check ran outside a Claude Code self-hosted runner's egress rule. Any line ending in `connects` or `answers` is supposed to show `FAIL` there. The suspicious ending is `is blocked`, which calls for correcting that check's address, unless the network simply has no such path, in which case you can disregard it. These readings apply only to the control run, the first pass of the egress check script `egress-check.sh` for the self-hosted Agent Proxy, a public beta feature.